**Which OAuth scopes does Zoom Whiteboard MCP use? I mostly care about reading boards, but I'm curious whether there's a write scope.**

For reading there are two scopes, as listed in the `zoom-mcp/whiteboard` skill of the partner-built Zoom plugin (anthropics/knowledge-work-plugins):

- `whiteboard:read:list_whiteboards`
- `whiteboard:read:whiteboard`

A write scope exists as well. The skill lists `whiteboard:write:whiteboard` under the write-capable Whiteboard metadata advertised by the gateway, apart from the read scopes. For your main use, the skill's read workflow calls for a user OAuth token with the two read scopes, followed by calls to the tools `list_whiteboards` and `get_a_whiteboard`.